**Where can I actually run a Claude managed agent with GitHub access? I've been telling people it's first-party Claude API only.**

That undersells it by two platforms. GitHub access is offered through the Managed Agents API on three:

1. the Claude API
2. Claude Platform on AWS
3. Claude Models on Google Cloud (Anthropic managed)

On each one the status is beta, and each covers all the models that the feature supports, such as `claude-opus-5-6`, `claude-sonnet-5-6` and `claude-haiku-5-5`. None of the three is further along in release status than the others. Wherever you run it, the feature requires the `managed-agents-2026-04-01` beta header.